Contributors write the `url` and `path` values in plugin marketplace entries, and an automated job that clones those plugins ends up using the values in shell commands. Before any such use, both values are checked against two lists: an allowlist of hosts and a blocklist of metacharacters. This is the posture of step 30 in the `validate-plugins` action, and the `bump-plugin-shas` action in `anthropics/claude-plugins-community` follows it as well.